A chief financial officer at a property and casualty carrier wonders whether slow claims handling is a service annoyance or an actual cost. Anthropic's case study on DXC Technology argues that it is a cost, in two ways. Time is one of the key drivers of claim severity: claims that take longer to settle cost more, even adjusted for type. Retention is the other exposure. The case study says customers leave a carrier for only two reasons, a mishandled claim or a price increase of more than 10% in a year. It adds that property and casualty carriers run 1% margins over the long term, and concludes that they can afford neither costlier claims nor lost customers. The case study offers this as the reason claims backlogs carried real cost before DXC adopted Claude.